**Questions and answers: the `anthropic-workspace-id` header in PHP**

*When does a PHP application have to name a workspace?*
The case arises when its Claude API key isn't scoped to a single workspace. The PHP SDK offers two routes: a `workspaceID:` argument on each `create()` call, or a middleware that sets the `anthropic-workspace-id` header for the whole client.

*What is a middleware here?*
It is a closure that receives the outgoing request and a `$next` callable, may alter the request, and returns the response from `$next`. The types are the `Psr\Http\Message` interfaces:

```php
use Anthropic\Client;
use Psr\Http\Message\RequestInterface;
use Psr\Http\Message\ResponseInterface;

$workspaceMiddleware = function (RequestInterface $request, callable $next): ResponseInterface {
    if (!$request->hasHeader('anthropic-workspace-id')) {
        $request = $request->withHeader('anthropic-workspace-id', 'wrkspc_...');
    }

    return $next($request);
};

$client = new Client(requestOptions: ['middleware' => [$workspaceMiddleware]]);
```

*Can one call go to a different workspace than the rest?*
Yes. A `workspaceID:` given on a call takes precedence over the middleware's value.

*Wouldn't the client's `extraHeaders` option be shorter?*
It is the wrong tool for this header. The tool runner and the Managed Agents methods send `extraHeaders` of their own, and those replace whatever the client was given, so the workspace header would be lost on such calls. The header that a middleware adds does reach the tool runner and the Managed Agents methods.

*Is `requestOptions:` limited to the constructor?*
No. The example above passes it to `new Client()`, where it applies to the client as a whole, but `create()` and the SDK's other methods accept `requestOptions:` for a single request too.